Anthropic's Code Modernization Playbook tells organizations at the start of a modernization effort to assess their testing and validation capabilities first. Its reasoning concerns functional equivalence, meaning that the modernized code behaves the same way the legacy system did. Organizations that already have comprehensive unit tests or evaluation suites can validate that this equivalence has been maintained. The advice opens the playbook's discussion of how to choose an implementation approach.